Version 1.0.0 is where a WordPress plugin begins when it is generated from wordpress-plugin-boilerplate by one command of a Claude marketplace plugin. Besides resetting the version number, that command renames everything, creates a GitHub repository, applies the settings for a protected main branch and pushes, according to the listing. It is the new command of WP Repo Standard:

```
/wp-repo-standard:new
```